Token use adds up when a job fans out to many agents, because each of them consumes tokens. In Claude Managed Agents (beta), you limit that through the system prompt, which should state both sides: the large tasks worth parallelizing and the small ones the agent does alone. A contract reviewer might handle one or two contracts directly, and for more than a few, read them in parallel and merge the findings. The parallel path is a workflow run, part of dynamic workflows under the `multiagent_20261001` type, which Amazon Bedrock lacks.